The stop reasons `refusal` and `model_context_window_exceeded` belong on the checklist for any Messages API code leaving Claude Haiku 3 or Claude Haiku 3.5 for Claude Haiku 5.5. A stop reason is the `stop_reason` value in a response. Add handling for these two values:

```text
stop_reason: "refusal"
stop_reason: "model_context_window_exceeded"
```

This step comes on top of the changes required of Claude Haiku 4.5 code.